**Q: I saved a version ID a while ago, and downloading it from the Compliance API's Artifact endpoint now returns `404`. I assumed that meant the Artifact was deleted. Is that the only cause?**

No. On `GET /v1/compliance/apps/code/artifacts/{artifact_id}/versions/{version_id}`, a `404` has several possible causes:

- The Artifact doesn't exist.
- The API key cannot read the Artifact.
- The version is no longer kept. Older versions are dropped as new ones are published, so list the Artifact's versions again and use a current ID.
- The organization's customer-managed encryption key can't be used. Retry once the key can be used again.

With an ID saved some time ago, re-listing the versions shows whether yours has been dropped.